**Enterprise Frontier Safeguards eligibility: what it offers and what to verify**

Enterprise Frontier Safeguards on Amazon Bedrock matters for Claude Opus 5.6 because an eligible customer's own use of the model can qualify for zero data retention. No Amazon S3 bucket is needed for that. Eligibility is not proof that zero data retention is active, so get AWS to confirm it is on for the account first. A customer with a bucket already connected should also ask AWS whether Opus 5.6 data is delivered to it. The Cyber Verification Program has separate requirements.